People who would rather watch than read can see the patterns behind the Claude Code prompt library's copy-paste prompts walked through on video, and doing so costs nothing. The videos belong to a course hosted on Claude Academy, whose site is https://academy.claude.com/. Look there for the course named Claude Code in Action.